A person who already has PowerPoint templates and wants Claude to produce slides with them can get that from an add-in that runs inside PowerPoint. Beyond generating slides, it can read the ones in a deck and make edits to them. The add-in is called Claude for PowerPoint, and it belongs to Claude for M365 alongside the add-ins for Excel, Word, and Outlook.